A reporting script at a retail chain replaces every empty value with zero, and its chart now claims that nobody used company-managed connector credentials in June 2026. The script reads Get Connector Usage (`GET /v1/organizations/analytics/connectors`), a Claude API endpoint for Claude Enterprise organizations that requires a `read:analytics` key, where null and 0 mean different things.

The fields `managed_auth_distinct_user_count` and `individual_auth_distinct_user_count` are null, never 0, in four cases: managed-auth reporting is not enabled for the organization, the value cannot be attributed to the row, the day predates 2026-07-01 (the data is forward-only, with no backfill), or no credentialed requests and no managed-token mint events were observed that day. A mint event is a managed credential being provisioned for a user's use of the connector. When credentialed requests or mint events were observed and attributed, both fields populate and an empty bucket reports 0. The developer should chart null as a gap.